A construction software team is decommissioning the private path that lets Claude read its project schedules. The developer's instinct is to shut down the containers immediately and tidy up the entries in claude.ai sometime later.

For an MCP tunnel in Claude Enterprise, the order runs the other way. The first removal step happens in claude.ai: an Owner (Owner or Primary Owner) opens **Organization settings > Connectors** at https://claude.ai/admin-settings/connectors and removes each custom connector that points at the tunnel domain.

The team had added three custom connectors on that domain, for schedules, permits, and drawings, so the Owner removes all three. Each removal step must be finished before the next one starts. The developer waits for the Owner's confirmation and only then moves on to stopping the tunnel stack.